No token file exists when an Idira Secure Workload Access (SWA) workload fetches its JWT-SVID identity token through a token provider, a function that the Anthropic SDK calls. For that reason `ANTHROPIC_IDENTITY_TOKEN_FILE`, part of the spiffe-helper file-based configuration, drops out of the list. The SDK still has to know which federation rule, organization, Anthropic service account, and workspace to use for Workload Identity Federation with the Claude API. The workload supplies those IDs in `ANTHROPIC_FEDERATION_RULE_ID`, `ANTHROPIC_ORGANIZATION_ID`, `ANTHROPIC_SERVICE_ACCOUNT_ID`, and `ANTHROPIC_WORKSPACE_ID`.